Both an old and a new API version are listed on the GKE cluster behind a grant-writing assistant, and no sandbox starts. The cluster runs self-hosted Claude Managed Agents and reached 1.37.2-gke.1325000 before the move to Agent Sandbox `v1beta1` ended.

The fix records `v1beta1` as the only stored version, and it could make every object of a type unreadable. Ask Google Cloud support first, unless the move's step that stores every object as `v1beta1` patched all of them on 1.36.3-gke.1767000 or a later 1.36 version. Then run these once for the cluster:

```bash
kubectl patch crd sandboxes.agents.x-k8s.io --subresource=status \
  --type=merge -p '{"status":{"storedVersions":["v1beta1"]}}'
kubectl patch crd sandboxclaims.extensions.agents.x-k8s.io --subresource=status \
  --type=merge -p '{"status":{"storedVersions":["v1beta1"]}}'
kubectl patch crd sandboxtemplates.extensions.agents.x-k8s.io --subresource=status \
  --type=merge -p '{"status":{"storedVersions":["v1beta1"]}}'
kubectl patch crd sandboxwarmpools.extensions.agents.x-k8s.io --subresource=status \
  --type=merge -p '{"status":{"storedVersions":["v1beta1"]}}'
```

Repeat `kubectl api-versions | grep agents.x-k8s.io` until only `v1beta1` appears. After that, reinstall the sandbox chart in environments still using `v1alpha1`, and update owner references in the rest.